**The `organization_id` parameter on Get Connector is optional, so I can always leave it off, right?**

Not always. A key with no organization of its own must pass the `organization_id` query parameter on every call to `GET /v1/organizations/connectors/{connector_id}`. The parameter names the organization to read, given as its UUID or its `org_`-prefixed ID; a value that is neither returns a 400. Get Connector is the Claude API endpoint that retrieves one Connector, a remote MCP server an organization has added. It belongs to the beta Connectors API, which only Claude Enterprise organizations can use, and each request needs the header `anthropic-beta: ce-connectors-2026-09-16`.